**Comparing the two skills in Google Tag Manager by Markifact**

Markifact's plugin for Claude, Google Tag Manager by Markifact, lets a user audit, build and publish Google Tag Manager (GTM) from within Claude. It appears in the claude.com plugin marketplace under Marketing and APIs. The package includes a Markifact connector, which connects to `api.markifact.com`, and two skills with different jobs.

| | `getting-started` | `google-tag-manager` |
|---|---|---|
| Subject | How to use the Markifact plugin | Working with GTM through Markifact |
| Coverage | Discovering and running marketing operations, selecting connections and accounts, working with files | Tasks such as container audits, reviews of tags, triggers and variables, building tracking changes in a workspace, and previewing |
| Intended use | Onboarding, or guidance on the plugin's workflow | GTM tasks |

The `getting-started` skill is about the plugin. It teaches a user how to find the available marketing operations and run them, how to choose among connections and accounts, and how to handle files. Its description reads "Use for onboarding or guidance on the plugin's workflow."

By contrast, `google-tag-manager` is about GTM. Its description opens with "Work with Google Tag Manager (GTM) through Markifact." An audit of a container falls under this skill, as does a review of tags, triggers and variables. Building a tracking change in a workspace and previewing are also among its listed uses.